**How to prepare the Claude Cookbook memory and context management notebook (Python)**

The Claude Cookbook notebook on memory and context management, published May 22, 2025, uses the Anthropic Python SDK to show Claude saving notes in files across conversations. Four pieces of setup come before any example runs.

**1. Install the packages.** You can name them directly in a notebook cell:

```python
%pip install -q anthropic python-dotenv ipykernel
```

The alternative is to install from the requirements file with `%pip install -q -r requirements.txt`.

**2. Supply an API key.** The notebook expects a `.env` file in its own directory. Make one from the template, then open it and add a key from https://console.anthropic.com/.

```bash
cp .env.example .env
```

The `python-dotenv` package provides `load_dotenv()`, which loads that file's values as environment variables.

**3. Choose the model.** The default is the alias for Claude Sonnet 4.6, chosen because an alias picks up updates automatically. Setting the `ANTHROPIC_MODEL` environment variable replaces the default without any code change.

```python
import os
from anthropic import Anthropic
from dotenv import load_dotenv

load_dotenv()

MODEL = "claude-sonnet-4-6"
if os.getenv("ANTHROPIC_MODEL"):
    MODEL = os.getenv("ANTHROPIC_MODEL")
```

**4. Create the client.** Before it builds a client, the setup cell tests the `API_KEY` variable. When there is no key, it raises a `ValueError` with the message "ANTHROPIC_API_KEY not found. Copy .env.example to .env and add your API key." When a key is present, it continues to `client = Anthropic(api_key=API_KEY)`.

A successful run with the default model prints `✓ API key loaded` followed by `✓ Using model: claude-sonnet-4-6`.